**Q: No charting tool available. Can I still get a waterfall from the finance plugin?**

Yes, in text form. For that case, the variance-analysis skill in Anthropic's finance plugin tells Claude to write out the waterfall, a bridge from one value to another through its drivers. The starting amount goes at the top, each driver gets its own line marked [+] or [-] with a signed amount, and the ending amount goes at the bottom.

The skill's example starts at Q4 Budget Revenue of $10,000K, lists drivers such as [+] Volume growth (new customers) at +$800K and [-] Churn / contraction at -$350K, and ends at Q4 Actual Revenue of $10,550K. A final line gives the dollar amount, percentage and direction: `Net Variance: +$550K (+5.5% favorable)`.